A franchise chain gives each branch its own Zoom sub account. An operations developer at head office wants to schedule, change and cancel meetings for branch staff from one central tool.

The classic OAuth scope for this is `meeting:master`. A scope is a named permission, and the Zoom plugin for Claude (anthropics/knowledge-work-plugins) describes this one as "View and manage sub account's user meetings". Its APIs include:

- creating, getting, listing, updating and deleting meetings
- updating meeting status
- listing past meeting instances
- using in-meeting controls
- getting a meeting's token
- getting the meeting invitation
- creating a meeting's invite links

The tool schedules with Create a meeting, changes with Update a meeting and cancels with Delete a meeting. The developer picks this scope because its description concerns a sub account's users, whereas `meeting:write` is described as "View and manage your meetings".